The clinical-trial-protocol skill in Anthropic's anthropics/healthcare repository tells Claude how to describe the randomization method in protocol Section 6.4 when a trial is randomized. Claude specifies the procedure (computer-generated randomization schedule, permuted blocks, stratified randomization) and the allocation ratio, such as 1:1 or 2:1. Stratification factors are listed if applicable, for example age <65 vs ≥65, disease stage or site. The system must be named: an Interactive Web Response System (IWRS), an Interactive Voice Response System (IVRS), or sealed envelopes.